`/claude-api managed-agents-onboard` takes a quickstart template name as an argument and onboards from that Claude Managed Agents template. One such name is `deep-researcher`:

```
/claude-api managed-agents-onboard deep-researcher
```

Templates also come up when the command is run with no argument. Once the user has described the job in the onboarding interview, a template that fits is offered once before the interview goes on.